# Troubleshooting the MCP Inspector web client: tool history and Events

**My earlier tool calls are gone from History.** The Tools tab's **History** panel lasts for one session, so disconnecting or switching servers empties it. It also holds at most 20 runs per tool. While a run is listed you can read its outcome, time and duration, and expand it for the arguments sent and the full result envelope.

**An event type is shown as excluded.** The Events tab, available on modern-era connections to servers that declare `io.modelcontextprotocol/events`, builds its list from `events/list`, with each type's description and supported delivery modes. Types with invalid `x-mcp-header` annotations are excluded, and the listing states the reason.

**The subscribe form says "Set a public address…".** No public address is configured for the Inspector's webhook receiver. Once one is set, **Use the Inspector's receiver** appears in its place and fills in the callback.

**I changed the public address, but a subscription still uses the old one.** Existing subscriptions are not moved to the new address. Unsubscribe, then subscribe again.

**A delivery is badged "v1a failed" yet was accepted.** That is intended. The badge, which can also read **v1a verified**, **v1a absent** or **v1a not checked**, reports on the server's optional ed25519 signature for information only. The `v1,` HMAC over the Inspector's secret stays the authority, and a `v1a,` result never causes a refusal. Egress IP ranges are likewise displayed without being enforced.

**Events seem to be missing.** Read the subscription's card, which tallies events, gaps, errors, reconnects, duplicates and invalid payloads beside its mode, state and cursor. **Filter Log** narrows the newest-first Occurrences log to that subscription, where gap, error, reconnect and termination markers sit between the payloads.